**Q: New to the TypeScript Agent SDK here. My loop over `query()` doesn't get any partial message events. Is there a switch for that?**

Yes, the switch is `includePartialMessages`. It is a boolean field of the `Options` object, the configuration you hand to `query()`, and its default is `false`. That default explains why you see no partial message events right now. Turn it on and the SDK includes those events in the message stream you are already iterating:

```typescript
import { query } from "@anthropic-ai/claude-agent-sdk";

for await (const message of query({
  prompt: "Hello",
  options: { includePartialMessages: true },
})) {
  console.log(message);
}
```

Don't confuse it with `includeHookEvents`, a separate boolean that adds hook lifecycle events to the stream.